**Q: I've shipped a few MCP Apps, and I thought `requestDisplayMode` always resolves, even when Claude says no. So why does my call reject when I ask for `sidebar`?**

A refusal and an invalid value are different outcomes. When Claude refuses a request for a display mode, the call resolves, the returned `mode` is the view's existing mode, and the view doesn't move. When you pass a value that the MCP Apps SDK doesn't define, such as `sidebar`, the promise rejects with an invalid params error and no `mode` comes back.

The SDK's values are `inline`, `fullscreen`, and `pip`. To move a view out of the conversation, request `fullscreen` from a click or key press in the view, then compare the returned `mode` with the one you requested.